A per-round table is one of the items that `/claude-api hillclimb` reports after iterating on a Claude-powered app against a fixed eval. Every round gets a row: the round, a one-line description of the change, the train score, the test score, and the guardrail columns with their baseline ratios. Train means the cases read while tuning; test means the held-out cases. Set side by side, those two columns show the generalization-gap trajectory, and the report says explicitly when they diverge round over round.